**Questions and answers: three lessons from "Claude Code for Data Engineering"**

"Claude Code for Data Engineering" is an Anthropic webinar about how the company's data engineering team uses Claude. These questions concern three of the skills it teaches.

**What does the triage lesson cover?**
It covers the design of a triage workflow powered by Claude. Triage here means sorting incoming information to find what needs action. The workflow brings operational signals together, and in the webinar's words it does so while "filtering out noise and elucidating action items."

**What are the review bots, and when do they act?**
They are automated reviewers created with Claude. What goes into them is a team's known pain points, which the bots encode. Their timing is the point of the lesson: violations get caught at PR time, PR being short for pull request.

**How does the webinar approach documentation?**
It teaches a conversational method. Requirements and design documentation are constructed through iterative dialogue with Claude, so the document develops over repeated exchanges.

**Who is that documentation meant for?**
Two audiences are named. The structure should allow human teammates to act on the document, and it should allow Claude sessions to act on it as well.

**How do the three lessons differ in what they produce?**
Each one yields a different thing. The triage lesson results in a workflow that turns operational signals into clear action items. The review lesson results in bots that check for known pain points at the pull request stage. The documentation lesson results in requirements and design documents usable by both people and Claude.